**Specification: a batch worker that finishes, fetches and tidies up**

*Purpose.* The worker produces PowerPoint decks with Anthropic's `pptx` Agent Skill, using the Claude Messages API, `claude-opus-5-6` and the Python SDK. Agent Skills are folders of instructions, scripts and resources that run in a container through the code execution tool.

*Stage 1: finish.* A long Skill operation can return with the stop reason `pause_turn`. The worker loops up to `max_retries` times and leaves the loop once the stop reason is anything else. Every pass appends the full response content as the assistant turn and repeats the request with the container ID, the same Skills and the same tool.

```python
client = anthropic.Anthropic()
skills = [{"type": "anthropic", "skill_id": "pptx", "version": "latest"}]
tools = [{"type": "code_execution_20250825", "name": "code_execution"}]
messages = [{"role": "user", "content": "Create a presentation about urban cycling"}]
max_retries = 10

response = client.messages.create(
    model="claude-opus-5-6", max_tokens=4096,
    container={"skills": skills}, messages=messages, tools=tools,
)
for _ in range(max_retries):
    if response.stop_reason != "pause_turn":
        break
    messages.append({"role": "assistant", "content": response.content})
    response = client.messages.create(
        model="claude-opus-5-6", max_tokens=4096,
        container={"id": response.container.id, "skills": skills},
        messages=messages, tools=tools,
    )
```

Dropping the `id` would move the request to a new container and lose the turn's earlier files.

*Stage 2: fetch.* Decks, like Excel, PDF and Word documents, are created during code execution and appear in the response as one `file_id` each. The worker must download each file's content with the Files API.

*Stage 3: tidy up.* After saving a deck locally, the worker removes it with `client.files.delete(file_id=file_id)`. It ends by logging what remains:

```python
for file in client.files.list():
    print(f"{file.filename} - {file.created_at}")
```